To train its call-center staff, a hotel chain wants a giant file of practice conversations, about 250k tokens, produced in one response. The developer's current workaround stitches several shorter responses together.

A beta on the Message Batches API allows up to 300k output tokens when this beta header is sent:

```text
output-300k-2026-03-24
```

It is supported on these models:

- Claude Opus 4.6, 4.7, 4.8, 5 and 5.5
- Claude Sonnet 4.6, 5 and 5.5
- Claude Haiku 5.5

Claude Opus 5.6, Claude Sonnet 5.6 and Claude Fable 5.2 are not on that list; their listed max output is 128K tokens, the synchronous Messages API limit. For a single 250k-token response, the developer should pick a listed model, such as Claude Opus 5.5, and send the request as a batch with the header.